**`core_metrics` in the Claude Code Usage Report**

`core_metrics` is the productivity object in each record returned by the Claude API's beta endpoint `GET /v1/organizations/usage_report/claude_code`. `commits_by_claude_code` counts git commits created through Claude Code's commit functionality, and `pull_requests_by_claude_code` counts pull requests created through its PR functionality. `num_sessions` is the number of distinct Claude Code sessions that the record's actor (the user or API key) initiated. `lines_of_code` gives the total lines `added` and `removed` by Claude Code across all files.

```json
"core_metrics": {
  "commits_by_claude_code": 8,
  "lines_of_code": {"added": 342, "removed": 128},
  "num_sessions": 15,
  "pull_requests_by_claude_code": 2
}
```